**`url` in a `managedMcpServers` entry and server recognition**

The `url` of a `managedMcpServers` entry is what Claude Desktop on 3P checks to recognize a remote MCP server when deciding whether its read-only tools run without a prompt (a behavior of 20.3155.0 or later). The match must be exact, as with Linear's server:

```json
"url": "https://mcp.linear.app/mcp"
```

A self-hosted Microsoft 365 server is the exception to this check. Any other server, such as one at a different path on the same host or an organization's own gateway in front of the service, has its read-only tools follow the same approval rules as its other tools.